Each request to a stateless Model Context Protocol (MCP) server has to be authenticated and authorized on its own, because the session handshake no longer exists. It is a MUST-level requirement that an implementation not let the missing initialization phase become a way around authentication. Per-request authentication is the only added security concern named by the proposal behind this design, SEP-2575, which was created on 2025-06-18 and has Final status.